The Figma and GitHub connectors play separate roles when Claude Cowork builds a clickable HTML prototype. Figma's connector reads the published components and variables, which makes the prototype use the real library. GitHub's connector pulls the design-system package, which makes the generated markup match what engineering ships. A connector gives Cowork direct access to an outside system, and both are set up under Customize → Connectors.